**Glossary of evaluation and improvement terms for ticket routing with Claude**

**Intent.** The category that a classifier on the Claude API assigns to a support ticket, such as Order Status.

**Accuracy threshold.** The share of correct classifications that an evaluation must reach. One sample value is 95 percent out of 100 tests.

**Cost threshold.** The target for cost per classification. A sample target is a 50 percent reduction on average, across 100 tests, from the routing method in use now. With both thresholds set, a team can tell empirically, impartially and at scale which method serves it best and what must change to fit its requirements.

**Additional strategies.** Techniques for complex scenarios that go beyond standard prompt engineering and guardrail strategies. The problem determines the choice: a taxonomic hierarchy for 20+ intent categories, similarity retrieval from a vector database for highly variable tickets, and explicit instructions or examples for expected edge cases.

**Taxonomic tree.** An arrangement of intents in which broad categories branch into narrower ones. Organizing intents this way is the first step in replacing one large classification prompt.

**Cascading routing.** The approach made possible by the second step, which is creating a series of classifiers at every level of the tree.

**Top-level classifier.** The classifier that sorts tickets broadly. A sample hierarchy uses General Inquiries, Billing Questions and Technical Issues.

**Sub-classifier.** A classifier that belongs to one top-level category and refines the result. In the sample hierarchy, General Inquiries includes Product Information, Order Status and Partnership Opportunities, among others. Billing Questions divides into Invoice Clarification, Payment Processing and Refund Requests. Technical Issues includes Software Installation, Hardware Troubleshooting and Network Connectivity, among others.